# Worked example: reading ssh.log to learn why Claude Desktop chose the built-in SSH client

An administrator expects Windows devices running Claude Desktop to open SSH remote sessions with the OpenSSH client, and wants to check two of them. Both have Microsoft OpenSSH 9.4 or later, which matters because a device with no usable OpenSSH client and no `sshClientPath` uses the built-in client for everything, regardless of `sshTransport`.

The administrator searches `ssh.log`, in the logs directory, for three strings:

```
master ready for
[SSH2Connection] Connected to
this connection attempt uses
```

The first indicates the OpenSSH client, the second the built-in client, and the third gives the reason. If the first two both show up for one connection, the later entry decides.

**Device A** has `sshTransport` unset. Its log shows `[SSH2Connection] Connected to`, and the reason line ends with `host_kept`. That value marks a host already in use. With `sshTransport` unset or `auto`, a host reached only through the built-in client remains on it unless the cause was temporary. Setting `system-openssh` moves it.

**Device B** gets `sshTransport` set to `system-openssh` from a bootstrap server only, yet it used the built-in client for a new host just after launch. One possible explanation is that the bootstrap configuration hadn't loaded yet. That is one of three temporary causes, and the same holds for configuration from the Enterprise Admin Console. The other two are an unreadable record of earlier connections, and Windows not starting `ssh.exe` or the `sshClientPath` program giving no answer. None of them keeps a new host on the built-in client.

To cover the gap on Device B, the administrator also sets `sshTransport` to `system-openssh` in the registry, so the value applies before the bootstrap response has loaded.